**Campfire in the Claude marketplace**

Campfire is an integration listed in the Claude marketplace at claude.com/marketplace/plugins/campfire. Its tagline is "Search, analyze, and export Campfire data." The data in question sits in a user's Campfire ERP, where ERP stands for enterprise resource planning, a kind of software that holds a company's business and financial records. The integration lets a user search, analyze, and retrieve that data directly in Claude.

According to the listing, users can ask questions in natural language, meaning ordinary sentences, about three subjects: projects, contacts, and financials. The listing also describes work that goes beyond single questions. It says that users can create board decks, generate insights from their data, and make informed decisions "as a native part of your AI workflow."

Financials are visible in the integration's tool list as well as in its description. A tool is a named operation that an integration makes available to Claude, and three of Campfire's tools carry the names of financial statements. They are `balance_sheet`, `cash_flow_statement`, and `income_statement`. In accounting, a balance sheet reports assets, liabilities, and equity at a point in time, a cash flow statement reports cash moving in and out over a period, and an income statement reports revenue and expenses over a period.

The Campfire page in the marketplace offers an "Add to Claude" link, which opens in a new tab.